**For a per-request log of Claude API calls, I want tokens in, tokens out and how the reply ended. Do I need to count tokens myself?**

The Messages API response already carries those values. Read `usage.input_tokens` and `usage.output_tokens` for the counts. Three further fields concern stopping: `stop_reason`, `stop_sequence` and `stop_details`. In the Claude Platform quickstart's sample call to `claude-opus-5-6`, this part of the response reads:

```json
{
  "stop_reason": "end_turn",
  "stop_sequence": null,
  "stop_details": null,
  "usage": { "input_tokens": 21, "output_tokens": 305 }
}
```

As the sample shows, `stop_sequence` and `stop_details` can be `null`, so let your log columns accept empty values for them. The token counts are nested under `usage`, while the three stop fields are at the top level.